Error-handling code built on the Anthropic TypeScript SDK had new API error codes to account for in December 2026. On 2026-12-14, version 1.21.0 introduced `mcp_server_name_invalid`. Four days later, on 2026-12-18, version 1.23.0 brought three more: a pair of organization codes, `organization_mcp_servers_disabled` and `organization_media_urls_disabled`, along with `schema_compilation_rate_limit_exceeded`.